**Why a proxy VM contacts `claude.ai` and `downloads.claude.ai`**

Traffic from a proxy VM to `downloads.claude.ai` and `claude.ai` comes from installing and updating the Claude Code that belongs to the proxy. That copy of Claude Code fetches the proxy binary from the Anthropic API, both on VMs and in Kubernetes. Reachability of `downloads.claude.ai` is also verified by a command of the self-hosted Agent Proxy, named `doctor`.